**What to do with a bucket after a region retires it**

A customer whose Google-managed project has retired a storage bucket in a region should not alter that bucket yet. Both the bucket itself and Anthropic's access to it need to stay in the state they had when the bucket passed verification, and this holds until `expires_at`. The Claude API's beta Data Controls API represents such a bucket as a `BetaGoogleManagedProjectRetiredBucket`.